# Worked Example: Sorting Features for a Cross-Platform Zoom Meeting SDK App

Suppose a team is building a Zoom Meeting SDK app for Windows, macOS and Linux. It needs to mute audio in a meeting, offer live streaming, and expose audio and video settings. The singleton hierarchy guide in the partner-built Zoom plugin (part of Anthropic's knowledge-work-plugins repository) supplies the paths and the platform split.

**Platform split.** Controllers are the SDK objects that each cover one feature domain. The guide counts 35 of them:

| Category | Count | Platform |
|---|---|---|
| Cross-platform | 15 | Windows, macOS, Linux |
| Windows-only | 20 | Windows only (`#if defined(WIN32)`) |

**Muting audio.** `IMeetingAudioController` belongs to the cross-platform group and is obtained from `IMeetingService` after the meeting is joined.

**Live streaming.** This feature appears among the guide's Windows-only features, so its controller is unavailable on macOS and Linux. For cross-platform apps, the guide advises wrapping access to Windows-only controllers in `#if defined(WIN32)` guards:

```cpp
IMeetingAudioController* audioCtrl = meetingService->GetMeetingAudioController();
if (audioCtrl) {
    audioCtrl->MuteAudio(0, true);
}

#if defined(WIN32)
IMeetingLiveStreamController* liveCtrl = meetingService->GetMeetingLiveStreamController();
#endif
```

**Settings.** These paths do not start at `IMeetingService`. For the Windows Meeting SDK, the guide routes them through `ISettingService`, where the team calls `GetAudioSettings()` for audio and `GetVideoSettings()` for video. If the app later adds recording or share preferences, the same service offers `GetRecordingSettings()` and `GetShareSettings()`.